Chronology mode, the choice of primary commands and the vocabulary of outputs are defaults that skills in the litigation-legal plugin (anthropics/claude-for-legal) do not fix on their own. They depend on how the user works litigation, which is saved as `in-house`, `firm-associate`, `solo` or `other`. The plugin's cold-start-interview skill writes that value during setup into the practice profile, its CLAUDE.md configuration file, at the top under the heading `## Role`.